doca-bench is the skill in the Claude marketplace's NVIDIA DOCA plugin that runs `doca_bench`, with DOCA 2.7.0 or newer. It takes four kinds of measurement: throughput, bulk latency, precision latency, and maximum bandwidth. These can be measured for RDMA, Compress, AES-GCM, SHA, DMA, EC, Ethernet, Comch, or GPUNetIO. The skill's name has a hyphen, while `doca_bench` itself is written with an underscore.